**Checking backlog without the on-demand orchestrator**

No Prometheus query against Claude Code self-hosted runners returns queue depth, because the runners export no such series. An environment with the on-demand orchestrator, the optional process that starts runners as sessions queue, gets that number from the orchestrator's metrics. A fixed fleet without it has to look elsewhere: open the **Cloud environments** admin page (claude.ai/admin-settings/cloud-environments) and view the environment's **Activity** tab. Team and Enterprise plans can use Claude Code self-hosted environments as a public beta.